`Cannot add marketplace "<name>": Claude Code reserves this name and cannot register a marketplace under it` appears when the `name` in a plugin marketplace's `marketplace.json` matches a member name that every JavaScript object has. Examples are `constructor`, `toString` and `valueOf`. Claude Code refuses the add and registers nothing. The owner needs to change `name` in `marketplace.json`, and the marketplace then has to be added again; if someone else hosts it, ask them for the rename. Before v2.1.296, the same add failed with an internal error instead of this message.